Member analytics has been on by default since July 11, 2026. The setting exists for Claude Enterprise organizations on usage-based billing and governs whether members see the hourly view and usage breakdowns in Settings > Usage. Because on is the default, an organization that wants to keep users from seeing those breakdowns has to turn the setting off itself.